**Incident review: one stalled command froze a Claude bash tool session**

*Summary.* A Python agent using Claude's bash tool (`bash_20250124`) stopped responding after it ran a command that waited for keyboard input. The bash tool is a client tool: Claude determines which command to run, and the shell process, the timeout and the safety checks belong to the application. The missing piece was in our code.

*How the hang happened.* Our session writes every command to one live bash process and reads the reply like this:

```python
def execute_command(self, command):
    sentinel = f"__CLAUDE_BASH_DONE_{uuid.uuid4().hex}__"
    self.process.stdin.write(f"{command}\necho {sentinel}\n")
    self.process.stdin.flush()

    output = []
    for line in self.process.stdout:
        if sentinel in line:
            break
        output.append(line)
    return "".join(output)
```

A pipe connected to a running shell never signals end-of-file, so the method can't read until the stream closes. It echoes a sentinel, a marker line that is unique for each call, and gathers lines until one contains the marker. The stalled command never finished, the marker never arrived, and the loop kept waiting.

*Root cause.* We had copied Anthropic's minimal `BashSession` example, which leaves out the timeout that a complete implementation needs.

*Fix.* Each command now has a deadline. When it passes, the application kills the shell and every process the shell started, then restarts the session. The shell was already launched with `start_new_session=True` in its `subprocess.Popen` call. That argument places bash in its own process group, which is what allows a timeout to kill all the children along with it.

*Ownership note.* Declaring the tool in a Claude API request supplies no shell and no deadline. Both are now listed as components our team maintains, next to command validation.